**Questions and answers: getting from stub handlers to a finished demo application**

These answers come from prompts/BUILD_PLAN_TEMPLATE.md, the project-plan template in anthropics/riv2025-long-horizon-coding-agent-demo. That repository was built for the AWS re:Invent 2025 demo and is now archived and unmaintained.

*Does the demo's coding agent write the backend in one pass?*
No. The template's build order divides it. Phase 2a produces the CDK infrastructure (AWS resources defined in code) together with stub Lambda handlers, and closes with a commit and push. Phase 2b waits for the CI/CD deployment and then implements the handlers in full.

*When does the frontend start talking to the real backend?*
That happens in Phase 3, when the agent wires `VITE_API_URL` into the frontend to connect it to the live API.

*What is left after that?*
Phase 4 remains: UI polish, test writing and the final commit.

*How does a plan say that the application is finished?*
The author defines "done" in the `<success_criteria>` element, across five dimensions. Functionality names the features that must work, and user experience covers responsiveness, transitions and feedback. Technical quality calls for TypeScript strict mode, no console errors and tests that pass. The remaining two are visual design, judged by adherence to the aesthetic guidelines, and the build, which should be clean and free of warnings.

*What data does the finished application contain?*
The template closes with `<sample_data>`, where the author provides realistic sample data with values for every entity type. The agent seeds this data into the application. The template gives two reasons for it: the data helps with testing, and it makes demos look realistic.